**What order does the Claude Enterprise member list come back in, alphabetical? And when should I use `retrieve` instead?**

The order isn't alphabetical. `GET /v1/organizations/users` in the Admin API sorts by when people were added, with the most recently added member first.

Use `retrieve` when you already hold the member's ID and want only that record. It maps to `GET /v1/organizations/users/{user_id}`. Both calls in the Python SDK look like this:

```python
import anthropic

client = anthropic.Anthropic()

for user in client.organization.users.list(limit=20):
    print(user.email)

one = client.organization.users.retrieve("user_01AbCdEfGhIjKlMnOpQrSt")
print(one.role)
```

An Enterprise Admin API key with `read:members` covers both. In that loop, `limit` is the page size rather than a total, because the SDK keeps fetching pages as you iterate.